To keep things uniform, a property management group's HTTP wrapper stamps a regional office's ID onto every call about Claude add-ons, whether the call fetches something or changes something. A reviewer questions the blanket rule.

The reviewer is right. The Plugins API (Claude Enterprise only) accepts the `organization_id` query parameter on any `GET` endpoint, and writes do not accept it. The wrapper should attach it to reads alone:

```
GET /v1/organizations/plugin_marketplaces?organization_id=<organization UUID>
```

It is also optional for most reads: when it is left out, the key reads the organization it was created in. The exception is a key with no organization of its own, which must always supply it. Naming a different linked organization works only with a `read:org_audit` or `read:compliance_org_data` key created for all linked organizations.